# Architecture decision record: platform for a price-monitoring assistant

**Context.** The assistant looks up many product pages per question, so the amount of search content entering Claude's context window affects token use. The team is evaluating `claude-fable-5-2`, `claude-mythos-5-2` and `claude-mythos-preview`.

**Model findings.** All three accept the Claude web search tool, as do `claude-fable-5-1`, `claude-fable-5`, `claude-mythos-5-1` and `claude-mythos-5`. Claude Mythos Preview has a narrower footprint: its web search support covers the Claude API, Claude Models on Google Cloud (Google managed) and Microsoft Foundry.

**Version findings.** The basic tool, `web_search_20250305`, loads every result into the context window, relevant or not. `web_search_20260209` added dynamic filtering, where Claude runs its own code over the results first and keeps what matters, lowering token use on search-heavy requests. Claude 4.6 and later models and Claude Mythos Preview support it.

**Platform findings.** Web search is stable on five platforms.

| Platform | What is offered |
|---|---|
| Claude API | Includes dynamic filtering |
| Claude Platform on AWS | Includes dynamic filtering |
| Claude Models on Google Cloud (Anthropic managed) | Includes dynamic filtering |
| Claude Models on Google Cloud (Google managed) | Basic `web_search_20250305` only |
| Microsoft Foundry | Listed as basic only; dynamic filtering is available on deployments hosted on Anthropic |

**Decision.** Build on the Claude API with `web_search_20260209`. It supports web search with Claude Mythos Preview and offers dynamic filtering.

**Consequences.** Because it uses dynamic filtering, `web_search_20260209`, like later versions, is not eligible by default for Legacy ZDR, EFS ZDR or HIPAA readiness. A later move to Google-managed Google Cloud would mean returning to unfiltered results.